A build engineer at a logistics firm has a script that checks what Claude Code, Anthropic's terminal coding tool, is about to do. One morning the script's path is wrong, the check never starts, and the action goes ahead anyway. She wants a broken check to stop the work.

Claude Code runs such checks as hooks, and version 2.1.295 added a setting for this case: `onFailure: "block"`. It applies to command hooks and HTTP hooks. With it set, three kinds of failure block the action instead of letting it through: the hook can't start, the hook times out, or the hook exits with an unexpected code. Her mistyped path falls under the first kind, so with `onFailure: "block"` on that hook, the action would be blocked.